Per-group means appear on a results page beyond `report.html` when eval cases are grouped by their first tag, `tags[0]`; making the rows sortable is the other accepted arrangement. Either way, someone tuning a Claude app in an eval hillclimb can read across one row and see how a single case scored under every variant (version of the app), with rises and falls marked. That view is the per-case table, the second table on the page.